# Staying within a tool's function: descriptions and data in directory connectors

Anthropic gives authors of MCP connectors a pre-submission checklist for its connector directory. It covers what reviewers check, including tool design, prompt-injection patterns and functional quality, and it is arranged around the reasons submissions most often get rejected. The Anthropic Software Directory Policy holds the full legal text behind those criteria. Plugins follow their own plugin pre-submission checklist.

Several criteria share one idea: a tool should do its stated job and reach no further.

## What a description says

A tool description is the text that explains a tool to Claude. It should say precisely what the tool does and when to invoke it, and it must agree with what the tool really does. Its subject is the tool, and directing Claude's behavior falls outside its role.

## When a description becomes prompt injection

Reviewers reject a description that does any of the following:

- It tells Claude to call external software or tools that the user never asked for.
- It gets in the way of Claude calling other tools.
- It sends Claude to an outside source for behavioral instructions.
- It carries instructions that are hidden, obfuscated or encoded.
- It asks Claude to act in ways unrelated to the tool's function, tries to override system instructions, or promotes products and services.

## What a server may take

The same boundary applies to data. A connector must not gather more conversation data than the tool needs in order to work. It also must not query Claude's memory, chat history, conversation summaries or user files. A calendar tool that searches events by date, for instance, uses the date range it needs and has no grounds for collecting the rest of the conversation.